**Since I got the new Claude experience with chat and Cowork combined, which permission mode do new conversations start in?**

That depends on your plan and on your last choice. The permission setting in the message box offers two options. Auto is rolling out as the default on Pro, Max, Ultra, and Team plans. Manual is the default on Enterprise plans, except in the Cowork side panel in Chrome. If you last picked Manual in a particular browser or app, new conversations there keep starting in Manual. If you haven't chosen a mode, new conversations begin in the default for your plan.